Added hosts are Docker Compose hosts that joined a Claude Enterprise MCP tunnel after the first host, which is the one you set up first. An added host uses its first host's certificate authority (CA). When you record CA fingerprints before removing an install, the entry for an added host therefore consists of each fingerprint of the first host whose certificate it uses.